The Zoom plugin's Revenue Accelerator reference, `revenue-accelerator.md` in the anthropics/knowledge-work-plugins repository, carries a warning about scopes. It says that scope names in the Zoom Revenue Accelerator API are defined per operation and that they are frequently granular. Its instruction follows from that: "Check the API Hub operation page for the exact scopes before implementation." The API Hub is Zoom's official publication of the API definition.